**Cosine distance in RAG search results**

Cosine distance is the score attached to each chunk returned by the vector search in the RAG (Retrieval-Augmented Generation) walkthrough of the Claude Academy course "Claude with Amazon Bedrock". A lower distance indicates higher similarity, which means a better match to the user's query. The score therefore helps show how confident the system is about the relevance of each result.